When a request to the Claude API asks for an experimental feature under a name that isn't valid, the API answers with an error. Suppose a developer mistypes `context-management-2025-06-27`, the name of the context editing beta, while setting the `anthropic-beta` header on a `POST /v1/messages` call. The response has HTTP status `400`, and the `type` field inside its `error` object reads `invalid_request_error`.